**Decision Guide: Which Endgame Skill Fits a Research Request?**

Several skills in the Endgame plugin for Claude gather information for GTM (go-to-market) work, and their uses sit close together. The wording of a request points to the right one. The matches below follow the descriptions in the plugin's Claude marketplace listing.

**Is the request about an account as a whole?** Choose account-brief. An account overview, account research, account prep and an account strategy snapshot are all requests it is meant for, and the result is a source-backed account brief.

**Is a particular meeting coming up?** Choose meeting-prep. It readies a GTM user for a customer, prospect, partner, renewal, implementation or internal account meeting. Asking to prep for a meeting, to get a pre-read or to identify attendees leads here.

**Is proof from customers needed?** Choose customer-evidence, which finds, evaluates and packages source-backed customer evidence. Its uses include customer proof, examples, quotes, references, case-study material, win evidence and product feedback.

**Is the question who is involved, or who to engage?** Choose stakeholder-map. It builds or updates a stakeholder map for an account, opportunity, renewal, implementation, buying committee, executive relationship or deal team.

Two pairs are easy to confuse. The word "prep" appears for both account-brief and meeting-prep: account prep goes to the first, and prepping for a meeting goes to the second. People appear in two places as well, since identifying a meeting's attendees is listed under meeting-prep, while mapping a buying committee or deal team is the job of stakeholder-map.